`contact_center_disposition:read:admin` is a classic OAuth scope for Zoom Contact Center with the description "View your contact center disposition information". Four APIs are associated with it: Get a disposition, List dispositions, Get a disposition set and List disposition sets. The entry is part of the classic scopes reference in the Zoom plugin's oauth skill, in the anthropics/knowledge-work-plugins repository.